Ninety days from the initial report, or the release of a fix if that happens sooner, is how long Anthropic asks a reporter to hold off on publicly disclosing a vulnerability in its Rust SDK. Once a fix is available, Anthropic says it will publish a security advisory on GitHub. These terms make up the coordinated disclosure approach in the security policy of the Anthropic SDK for Rust, in the anthropics/anthropic-sdk-rust repository.